**Ports and schemes in `serverUrl` patterns**

A `serverUrl` pattern in Claude Code's MCP lists, `allowedMcpServers` and `deniedMcpServers`, can name a port or replace it with `*`. As allowlist entries, these patterns allow the following:

| Pattern | Allows |
| :- | :- |
| `https://mcp.example.com:8443/*` | Port 8443 only |
| `https://mcp.example.com:*/*` | Any port, 443 included |
| `http://localhost:*/*` | Any port on localhost |
| `*://mcp.example.com/*` | Any scheme to that domain, each on its default port only |

Wildcarding the scheme alone, as in the last row, doesn't open non-default ports.